**How to Build a New Workbook with the xlsx Skill's openpyxl Pattern**

These steps follow the xlsx skill used by the Excel agent in `excel-demo`, part of the anthropics/claude-agent-sdk-demos repository. The skill uses openpyxl, a Python package for creating and editing Excel files with formulas and formatting.

1. Start a workbook with `Workbook()` and take its active sheet.
2. Assign values or formula strings to cells, and add a whole row with `sheet.append`.
3. Format cells with `Font`, `PatternFill` and `Alignment` from `openpyxl.styles`, and set widths through `column_dimensions`.
4. Save the file.

```python
from openpyxl import Workbook
from openpyxl.styles import Font, PatternFill, Alignment

wb = Workbook()
sheet = wb.active

sheet['A1'] = 'Hello'
sheet['B1'] = 'World'
sheet.append(['Row', 'of', 'data'])
sheet['B2'] = '=SUM(A1:A10)'

sheet['A1'].font = Font(bold=True, color='FF0000')
sheet['A1'].fill = PatternFill('solid', start_color='FFFF00')
sheet['A1'].alignment = Alignment(horizontal='center')
sheet.column_dimensions['A'].width = 20

wb.save('output.xlsx')
```

5. Recalculate. After the save, cell B2 contains only the formula text, since openpyxl keeps formulas without evaluating them. The skill's `recalc.py` script computes the values, and its optional second argument is a timeout in seconds:

```bash
python recalc.py output.xlsx 30
```

The skill also sets style rules that differ between the script and the workbook. Python written for Excel work should be minimal and concise, with no unnecessary comments, verbose variable names, redundant operations or unneeded print statements. The Excel file, in contrast, should carry documentation: comments on cells with complex formulas or important assumptions, data sources for hardcoded values, and notes on key calculations and model sections.